**I have the model name as a `String`. Must I convert it first?**

*New to the Anthropic Java SDK. My code holds the name of a model in a string variable, and I see there's a `Model` class.*

For the model field, no conversion is needed. Builder methods in the Anthropic Java SDK that accept enum-like types such as `Model` often have a `String` overload too, and that overload calls `of(...)` on your behalf:

```java
import com.anthropic.models.messages.MessageCreateParams;

MessageCreateParams params = MessageCreateParams.builder()
    .model("some-new-model")
    .maxTokens(1024L)
    .addUserMessage("Summarize this changelog")
    .build();
```

The `.model("some-new-model")` line is equivalent to `.model(Model.of("some-new-model"))`, where the name is a placeholder. "Often" does not mean "always", so where a builder lacks the overload, call `of(String)` yourself. These forms are primarily meant for values that the SDK doesn't include yet; otherwise typed constants are preferred.